Equity analyst Mei wants market data to flow into her Excel model through Claude. At her previous firm she linked a data provider herself. At her new bank, where Claude for Excel runs through an LLM gateway, she finds no catalog to browse and no way to add one.

What she is looking for is a connector. With a Claude account sign-in, the Claude Office add-ins offer connectors such as S&P and FactSet. Through a third-party platform, connectors are limited to remote MCP servers that the admin configures. No connector directory exists on that path, and users can't add their own. Members of an organization that manages the add-in from the Enterprise Admin Console get the same arrangement.

Mei's route is to ask her admin to configure a remote MCP server for the data she needs.